A missing `data` row in a response to a Claude for Government tenant usage key (beta) is not proof of zero usage, since the Analytics API omits the usage of excluded organizations. To tell the cases apart, look up the organization in the response's `organizations` list. A value of `false` in `included` marks it as excluded. The setting that caused this is reported as either `analytics_api_off` or `tenant_usage_keys_off`, in the field `excluded_because`.